"What does it actually cover?" a startup founder asks while comparing finance tools. He needs to send customers their bills, account for the revenue that comes in, and produce statements for his board, and he would like to ask questions about the numbers in plain language. Campfire, an accounting software provider for high-growth tech companies, lists those areas among the parts of its Claude-powered platform.

According to Anthropic's case study of Campfire, the platform includes invoicing, billing, revenue accounting, financial statements, and AI-powered conversational reporting. The first four items match the founder's billing, revenue and statement needs. The last, conversational reporting, matches his wish to ask questions in ordinary words. Campfire uses Claude in this platform to automate complex accounting tasks and to reduce the time that monthly closes take.